**Once an MCP feature is Removed, is it wiped from everywhere?**

Not from everywhere. In the Model Context Protocol (MCP) specification, Removed means that the feature has been deleted from `draft` and will be absent from the next revision released as Current. Its description survives in the Final revision in which it last appeared, so you can still read how it was specified.

The rule for implementers is strict, though: an implementation targeting that next Current revision must not depend on the Removed feature. If you are moving your code to that revision, eliminate any dependence on the feature, and treat the older Final revision as the place where it remains documented.